# What an Inference hooks AI security server is

Inference hooks, a feature available only to Claude Enterprise organizations, let an organization's own service approve or reject governed requests to Claude. That service is called an AI security server. It is an HTTPS service, and Anthropic is the caller: each governed request produces a signed `POST` containing the conversation transcript, and the server replies with a verdict, either allow or deny.

Each JSON body that Anthropic sends is a frame, and its top-level `type` field identifies one of three events:

| `type` | When it is sent | Setting required |
| --- | --- | --- |
| `"prompt"` | Once per governed inference request, before inference starts | None beyond Inference hooks |
| `"tool_call"` | When a model response contains tool calls, before any of them runs | **Validate tool calls** |
| `"file"` | For a file covered by a file check, before the file is stored | **Check files** |

All three events make Anthropic wait. The wait ends when the server answers or when the verdict timeout elapses. Organizations don't all receive the same kinds of frame, so a server can't count on seeing all three, and it should cope gracefully with a `type` value it doesn't recognize.

The prompt frame has nine fields: `type`, `request_id`, `tenant_id`, `actor`, `source`, `messages`, `session_id`, `model`, and `metadata`. The transcript is in `messages` and runs up to the current model call. Three top-level string fields may be null. `tenant_id` is an opaque identifier for the organization, `session_id` is an opaque conversation identifier that is set when one exists, and `model` is the public model identifier when it is available.